**Commenting on or running a plan shown in the Claude Code sidebar**

Suppose one line of Claude's finished plan needs feedback before any work on it begins. In Claude Code's plan sidebar, you start from the empty prompt input with `→`, choose the line using `↑` and `↓`, write the comment, and submit it with `Enter`. If the plan needs no comments, `Enter` alone in the empty input tells Claude to carry it out. These keys belong to the sidebar that `/plan` opens in v2.1.346 or later, in fullscreen sessions with a terminal of 110 columns or more.